**Test plan: four scenarios for a client that serves subagent tool calls**

These scenarios exercise a client of Claude Managed Agents (beta header `managed-agents-2026-04-01`) in a multiagent session. The *primary stream* is `/v1/sessions/{session_id}/events/stream`, and a subagent's *thread stream* is `/v1/sessions/{session_id}/threads/{thread_id}/stream`.

**1. A custom tool call while another thread is busy.** Replay an `agent.custom_tool_use` event cross-posted from one subagent while a second thread stays `running`. The client passes if it handles the call on arrival. It fails if it holds out for `session.status_idle`, since the session becomes `idle` only when no thread is running, which can be much later.

**2. Idle event before the tool event.** Deliver a subagent's `session.thread_status_idle` first, and the `agent.tool_use` event listed in its `stop_reason.event_ids` afterward. The same ordering can occur with `agent.mcp_tool_use` and `agent.custom_tool_use`. A `user.tool_confirmation` sent in the gap can return a 400 error. The expected behavior is to confirm once the call's own event reaches the primary stream with `evaluated_permission` set to `ask`.

**3. One response, two copies.** Feed the same `user.custom_tool_result` through both streams with different `id` values. A passing client records one response, matched on `type` and `custom_tool_use_id`. Repeat with `user.tool_confirmation`, matched on `type` and `tool_use_id`. A client keyed on `id` counts two.

**4. A denial under `auto`.** Simulate the server denying a subagent's call under the `auto` permission policy. Place the event and the error tool result on the thread stream only, with nothing on the primary stream, and keep the subagent running. The client shouldn't expect a prompt or mark the subagent as stopped, and any feature that reports denials must read them from the thread stream.